A contributor who manages a community treasury wants a quick look at current holdings in Tres Finance. He assumes that the faster option, which skips history, only reads data and leaves stored records untouched. That assumption is wrong. The `tres-data-collection-commit` skill in the TRES Finance plugin for Claude Code notes that a balances-only commit still writes data.

A commit is the run that pulls on-chain data into Tres for onboarded wallets, and balances-only mode is selected by setting `balancesOnly` to `true` in the `triggerCommit` mutation. In that mode Tres updates the per-wallet balance snapshots. The one thing it skips is transaction ingestion. After his run, the stored balance snapshots for the covered wallets are refreshed, while no transactions are brought in.